An administrator scheduling a Monday rollout has two jobs in her device-management queue: one installs Claude Desktop, and the other delivers the company's settings. She wants staff to reach the company's own setup the very first time they open the app.

For Claude Desktop on third-party (3P), the order depends on the delivery model. On the MDM profile path and the bootstrap server path, the configuration should be deployed before the app. Users who then open Claude for the first time land directly in the third-party deployment. She uses an MDM profile, so the settings job goes first and the install job second.

With the Enterprise Admin Console, which Anthropic hosts, only the app goes to devices. Administrators save a configuration in the console first, and users then install the app and sign in.